# Questions and Answers: Pay Setup, PTO and Cross-Checks in payroll-prep

These answers describe the anomaly rules of the payroll-prep skill in Anthropic's Small Business plugin, where each check raises a flag for the business owner.

**Does a pay cut get flagged, or only a raise?**
Both are flagged. Any rate that differs from the last run fires, and the flag carries the two rates and the effective date.

**Which staffing changes are caught?**
The skill flags a classification change (hourly to salary, or employee to contractor), a new person who has no hire record, and someone paid on the last run who is absent from this one. It also flags a salaried person whose logged hours point to an unpaid partial week.

**Where does the paid time off (PTO) balance come from?**
It comes from the payroll source: `get_time_off_balances` in Gusto, or policy balances in QuickBooks Payroll. The skill flags PTO that exceeds this available balance, and it never estimates a balance from accrual rules.

**Does PTO count toward overtime?**
Usually it does not, and the rules require that assumption to be stated for a week containing both PTO and overtime.

**Is holiday pay added automatically?**
No holiday premium is ever assumed. It applies only where the owner has a stated policy.

**What is checked above the level of one employee?**
Three cross-checks run. A move of more than 10% in the run's gross pay from the prior period is flagged with its driver named. For a business that tracks labor to jobs, labor hours that do not reconcile to job hours are flagged. So is any job carrying labor charges with no active work order.